**Decision guide: does the Bota plugin fit the task?**

Bota is a Claude marketplace plugin that connects Claude to what a user has recorded on a Bota device, namely meetings, calls and conversations away from the desk. Its purpose is searching, reading and playing back those recordings and their transcripts inside Claude. The cases below, based on the plugin's listing, sort tasks into those it handles and those it does not.

**The task is to hear a specific moment.** This fits. Results are shown in an interactive Bota card, and its Play control plays the exact moment that matched the question.

**The task is to read a conversation in full.** This also fits. The full transcript can be opened with speakers and timestamps, and a tap on any line plays the audio from there.

**The task is to edit, share or delete a recording.** This does not fit. The listing says "Bota is read-only." Claude's access extends to searching, reading and playing recordings, and it can't change, share or delete them.

**The task expects Claude to read recordings unprompted.** This does not fit either. In the listing's words, "Claude reads recordings only when you ask about them."

**The task depends on which tools are available.** The plugin provides five, and the complete set is `search`, `fetch`, `list_recordings`, `get_recording_audio` and `get_recording_media`.